**Sorry, new to all this. Claude wants files from PayPal and Stripe for my taxes. Where do I click to get them?**

Each processor has a three-step path in the CSV fallback of the tax-season-organizer skill, which belongs to Anthropic's small-business plugin. The skill uses this fallback if any connector (its direct link to a tool) is unavailable.

For PayPal, the file to export is the transaction history, found at Activity → Download → CSV.

For Stripe, the file is a payout report, found at Dashboard → Payouts → Export.

The two files are different kinds of report, so PayPal's route starts from Activity and Stripe's goes through Payouts. Once the files are uploaded, the skill has Claude read them as CSVs.